After signing in to the Claude Console from Claude Code without an API key, a user gets a `Profile` row in the `/status` output. The row is there because this keyless sign-in, supported in v2.1.242 or later, is stored as an Anthropic profile and is treated like any other one. Its rank among the user's other credentials follows the profile rules, as does the handling of features that require a claude.ai login.